To find out what JSON structure a file like evals.json or grading.json should have when working with Anthropic's skill-creator skill, the place to look is the skill's additional documentation. That documentation is held in the `references/` directory of the skill, in the claude-plugins-official repository on GitHub. The document there that sets out these JSON structures is `references/schemas.md`.